Developers building tool use with Claude in Rust write the loop themselves: their code deals with each tool call, sends back the tool results and keeps track of the conversation. This approach is called the manual loop. It is the route for Rust because the beta feature that automates those steps in seven other SDK languages, the tool runner, is absent from the Rust SDK.